"Push guard" is the question raised by the example mod that illustrates Anthropic's changelog announcement of Claude Code mods. That mod holds `git push` and shows the Push guard question in the terminal. Mods are small TypeScript functions that hook into what Claude Code does and run before, after, or instead of it.